**Plugins in Claude chat: where they appear**

Plugins in Claude chat can be both installed and used from within a chat conversation. They appear in two places: in chat on the web, and in the Chat tab of Claude Desktop, the desktop application. Anthropic announced the change in its claude.com changelog, in an entry that says, "You can now install and use plugins in chat."